**Q: I flew to Lisbon and "Personal Finance" vanished from my Claude sidebar. Are my banks gone?**

Your banks stay linked. Personal Finance is US only, so outside the US, or on a VPN that connects from another country, it doesn't appear until you're back. If it's missing while you're in the US, check a few things. Confirm your plan, since the beta covers Pro, Max, and Ultra but not Free, Team, or Enterprise. Use your personal account rather than a Team or Enterprise account, and update the app. The rollout is gradual, so the feature may also not be on for your account yet.